**Q: A customer wants a go-live date for zero data retention on Claude through our product. We got word from Anthropic that end customers apply directly. What can I promise?**

A: Don't promise a fixed date, because Anthropic reviews each application and that review can take several weeks. On Claude Platform, this route applies to vendors that Anthropic told their customers ("end customers") apply to Anthropic directly for zero data retention (ZDR) on Covered Models. Your part is to send the end customer an enrollment link, which they use to apply in Anthropic's Verification Portal. The decision belongs to Anthropic. You move that customer's traffic to your ZDR workspace only after Anthropic approves them. Until then, their requests to the models that your terms cover go through your workspace with 30-day retention.